Text sent to an agent in Claude Managed Agents reaches more than the agent's current turn. It is stored in the session's event history, it is included in compaction summaries, and it is returned when a client lists the session's events. Those three destinations are the reason API keys are ruled out of both the system prompt and user messages. The listing call that would return such a key is `events.list()`, written as `client.beta.sessions.events.list(session.id)` in the TypeScript SDK.